Haruka runs a small design studio in Osaka and follows technical talks far more easily in Japanese than in English. A friend told her that Code w/ Claude 2026 Tokyo had a Japanese-language talk about making Claude part of everyday routines, and she wants the exact title and speaker so she can look it up.

The talk was "How to integrate Claude into your daily life," given by Yuta Hayashi of Determinant, Inc. It was on the Builder stage, one of the event's two talk tracks alongside the Founder stage, and the agenda marked it as presented in Japanese. Its slot was 11:30 – 12:00 Japan Standard Time (JST), among the morning sessions. That language marking matters for Haruka because most sessions at Code w/ Claude 2026 Tokyo ran in English and only some were in Japanese.